**Steering an agent twenty turns in**

Twenty turns into a session, a developer decides that a Claude Opus 5.6 agent should start giving progress updates. The safe route is to append a new message that carries the instruction. Swapping in an edited system prompt at that point is risky, because the Claude API may reject the request with a 400 error. The check that can fail in this case is the prefix check, and it is the reason to reserve system prompt edits for new conversations.